A finance operations analyst sees the AWS bill for Claude usage rise, and the cloud team finds model IDs that begin with `eu.` where they used to see `global.`. Nobody remembers changing anything, apart from a Claude Desktop update.

Claude Desktop v18.19841.1 (2026-12-01) changed third-party (3P) deployments on Amazon Bedrock that use an API key or credential helper and have no `inferenceModels` setting. In those deployments, new sessions with no saved model start on a geographic profile, such as `eu.`, where AWS lists one. AWS charges more for that profile, and it falls under a separate quota.

To keep `global.`, the administrator lists `global.` IDs in `inferenceModels`.